**Q: I've used Claude for a good while, and my understanding is that picking a model is the only control I have over how it responds. Still true?**

It isn't the only control. In the Claude apps, you can make two more choices besides the model. The first is effort: you choose how much effort Claude puts into each response. The second is extended thinking: you choose whether Claude uses it. These are in addition to the model selector, which you open by clicking the current model name, shown below the text input on web and desktop or at the top of the screen on mobile. The Claude Help Center has an article on changing the model, effort, and thinking settings.